**What can change server-initiated requests and streaming in MCP**

Server-initiated requests and streaming capabilities in a Model Context Protocol (MCP) setup depend on how it is configured. An engineer building a production MCP server that relies on either capability should know which settings are in use, because those two areas are especially sensitive to MCP's configuration flags.